**Briefing: auto mode moves to server-side safety checks on February 16, 2027**

On December 18, 2026, Anthropic published a deprecation notice in the Claude changelog titled "Auto mode changes on February 16, 2027." It concerns where auto mode's safety checks run. Starting February 16, 2027, auto mode will require server-side safety checks, and client-side checks will stop working. Anthropic asked users to do two things before that date if they want to keep using auto mode: update their Claude products and check any gateway they use.

**Product versions.** The minimum releases are Claude Code 2.1.345 and Claude Desktop 19.9903.1. Later versions of either product also qualify.

**Gateways.** Some users send their traffic through an LLM gateway or proxy, an intermediary between the Claude product and the model. Anthropic set two conditions for such a gateway. It has to pass requests and responses through unchanged, and it has to route them to a Claude model. The first condition covers both directions, so a gateway that forwards requests intact but alters responses does not meet it. Anthropic points to its gateway guide for this check.

**Consequence of missing the date.** Anthropic warned that users who skip the required updates may lose access to auto mode. It added that scripts, CI jobs and runners may fail, "in some cases without a clear error." A failure after February 16, 2027 therefore may not come with a message that identifies its cause.